**Before rolling out a fresh Claude model, which event types should I expect to be disabled? We self-host Claude Managed Agents and haven't settled on Amazon Bedrock or Google Cloud yet.**

Expect `system.message` events to be off. A self-hosted Claude Managed Agents server disables them by default for any model newer than the server's own release, and your choice of backend doesn't change that. The default applies under all five `inference.provider` values: `anthropic`, `bedrock`, `vertex`, `foundry` and `gateway`.

The relevant setting is `system_message_supported`, which belongs to a model entry, the block in the server's settings that describes one model. Read up on it in the reference for model entries before you enable the events, and restart your servers after changing any setting.